Why might a confirmation fail with a 400 error when its ID came straight from the server's list of pending calls? In a Claude Managed Agents (beta) multiagent session, a `user.tool_confirmation` can fail that way if the call's `agent.tool_use`, `agent.mcp_tool_use`, or `agent.custom_tool_use` event hasn't arrived yet. The session-level (primary) stream doesn't always deliver those events first. What can precede them is the subagent's `session.thread_status_idle` event, which lists them in `stop_reason.event_ids`.